**Q: Our executive director won't sign the AI use policy for Claude until she's read something official about data. What do I send her, and what if legal wants more?**

Forward two articles from Anthropic's Privacy Center: "Is my data used for model training?" and "How long do you store my organization's data?". Those are the pair meant for whoever signs the policy. If legal counsel or your board asks for deeper material, point them to the Anthropic Trust Center and the Data Processing Addendum. Between them, these provide Anthropic's certifications, its sub-processors, security documentation and the contractual data terms. Where a summary differs from your organization's agreement with Anthropic, the agreement governs.